**Found `interleaved-thinking-2025-05-14` in our old request code. What is it, and which Claude models still need it?**

That string is the beta header for interleaved thinking, the feature in which Claude reasons about a tool result before its next call or answer. On the Messages API it is required for Claude Haiku 4.5 and Claude Opus 4.5. For those two models the header alone doesn't do the job: they interleave only when the request also uses extended thinking, which is deprecated. No other models are listed as requiring the header. Where interleaved thinking has available status, as with Claude Opus 5.5 on the Claude API, the Messages API has it on by default as part of adaptive thinking.